**Preventing automatic installation of the IDE extension**

Running `/ide` in Claude Code can install the IDE extension, and in versions earlier than v2.1.318, simply starting `claude` in a terminal of VS Code, Cursor or Devin Desktop also installs or updates it. Both are blocked by the environment variable `CLAUDE_CODE_IDE_SKIP_AUTO_INSTALL` with the value `1`. The equivalent through a setting is to make `autoInstallIdeExtension` `false`.

```json
{
  "env": {
    "CLAUDE_CODE_IDE_SKIP_AUTO_INSTALL": "1"
  }
}
```